Swapping out the default HTTP client without dragging in unnecessary dependencies is possible because the Anthropic Java SDK is split into three artifacts. Two of them are `anthropic-java-core` and `anthropic-java-client-okhttp`. The third bundles that pair: it depends on both, makes the APIs of both available, and adds no logic. That bundling artifact is named `anthropic-java`.